**When is the `anthropic-workspace-id` header needed?**

*Saw this header in a teammate's notes for our C# integration. Does every request need it, or only some?*

It depends on the key. When your API key is a personal or service account key that is scoped to the organization, requests from the Anthropic C# SDK must carry the workspace ID in the `anthropic-workspace-id` request header. That is the condition to check: the kind of key and whether its scope is the organization. If your team's service runs on such a key, your teammate's note applies and the header has to be set. The C# SDK offers a per-request option for selecting the workspace, so the choice can be made on an individual call.